# Troubleshooting: reading a `Stopped watching` line across Claude Code versions

**Symptom:** Claude was following up on your pull request after `/ship` or `/steward`, and it no longer does. That follow-up work is called a watch.

**First step:** In a terminal session, type `/tasks` while Claude is idle to check whether the watch is still running. If it ended, find the line that starts `Stopped watching`. The text after "because" is the reason, and the line may give a command that starts the watch again.

Several reasons changed wording between versions:

| Current wording | Before v2.1.331 | Cause |
| :- | :- | :- |
| `the watch was cancelled` | `its check-in was cancelled` | `Esc` or `Ctrl+C` at the prompt or while Claude worked, or the task was stopped in `/tasks` |
| `another loop took its place` | `its check-ins were replaced` | You started a `/loop` |
| `a deny rule now blocks a command that the watch runs` | `a deny rule now forbids a command that the watch runs` | A deny rule covers one of the watch's commands |
| `Claude's last turn` or `the watch had no next check-in set` | `no next check-in was set` | Claude set no next check-in, its term for its work on the pull request |

The last row has another older wording, `the watch stalled`, from before v2.1.339. Typical causes are a turn that ended in an error or a permission prompt that you declined. If the line says `Fix that first`, fix the error above it before you type the command.

To see a deny rule, use `/permissions` in a terminal session or your settings files. Closing the `/tasks` list with `Esc` doesn't cancel a watch.

Two more reasons point to your own commands: `you moved to another session` (`/clear`, `/resume`, or `/branch`) and `your new command took over this session` (another `/ship` or `/steward`).